**Q: I came across something called `renewal-watcher` in Anthropic's legal repo. What does it actually do?**

Renewal Watcher (`renewal-watcher`) is a Claude Managed Agent template in Anthropic's GitHub repository anthropics/claude-for-legal, meaning a deploy manifest that a platform team runs behind its own workflow engine. Its job is to keep watch over contract renewals. The agent scans a contract repository for upcoming renewal and cancel-by deadlines and cross-references what it finds against the team's playbook. It flags contracts with upcoming deadlines, playbook deviations and escalation triggers, and then writes an alert report. The template lives in the repository under `managed-agent-cookbooks/renewal-watcher/`.